**Q: The consent prompt text in my Bedrock Managed Agents session says only "[link removed]". Where did the message go, and can I auto-link URLs in it?**

The service removed it. In the beta Managed Agents API on Amazon Bedrock, it takes the link out of the `message` of a URL request on an `agent.mcp_elicitation` event. A word holding the link's host becomes `[link removed]`. If another word holds a part of the link that can be secret, the entire text becomes `[link removed]`.

Don't auto-link anything. `message` is untrusted plain text from the MCP server, at most 10,000 characters, and empty when the server gave none. Display it as plain text and leave every address in it unclickable.